Tomás is building a booking site for music tutors. When a lesson ends, he sometimes wants the video panel gone from the page and sometimes wants the student to exit the call while the interface stays in place.

The Zoom Video SDK UI Toolkit, Zoom's prebuilt web video interface, has a separate core method for each case. The ui-toolkit skill of the partner-built Zoom plugin in Anthropic's knowledge-work-plugins repository lists four. `joinSession()` starts a video session. `closeSession()` ends the session and removes the UI. `leaveSession()` leaves without destroying the UI. `destroy()` cleans up the UI Toolkit instance.

So Tomás uses `closeSession()` when the panel should disappear and `leaveSession()` when it should remain. Joining and closing both take the container element:

```javascript
uitoolkit.joinSession(container, config);
uitoolkit.closeSession(container);
```

The skill also says always to call `destroy()` on cleanup.